**Setting how hard Claude works in a Bedrock agent**

How hard Claude works on each inference call can be configured for a Claude Managed Agents agent on Amazon Bedrock. Leaving it unset gives the model's default level, if there is one. A later update that resends the stored model ID without a level retains the stored one, as long as the model still accepts it. In the beta `POST /anthropic/v1/agents` body, the setting is `effort` inside the `model` object. It takes a string like `"low"`, `"medium"` or `"high"`, or the object form:

```json
{"model": {"id": "us.anthropic.claude-sonnet-5-5", "effort": {"type": "high"}}}
```